An escape-room design tool asks Claude for a complete puzzle chain, and now and then the final lock has no solution: the text breaks off in the middle of a sentence. The developer's handler saves whatever came back, and on a complaint it sends the identical request again.

The Claude API response explains the break:

```json
{
  "stop_reason": "max_tokens"
}
```

This value means the output hit the `max_tokens` cap and was cut off mid-thought. The model never sees the cap, so it has no way to plan an ending that fits under it. The handler should check `stop_reason`, count such a response as a failed attempt and not retry it with the same cap. A higher cap gives the chain room to finish. If shorter chains are the goal, the prompt should specify the exact output shape, ideally with an example.